Mei is the only programmer at a small publishing house. Her background is in building web forms, yet the next request on her list clearly belongs to a field she never studied, and there is no specialist to ask.

Among the benefits that Anthropic lists in its article on transitioning to agentic coding is "democratized access to complex development capabilities." Agentic coding refers to AI agents, such as Claude Code, that execute development tasks rather than only suggesting snippets. The article argues that this makes sophisticated development accessible regardless of a person's specialization. Tasks that require deep expertise become achievable, it says, when the developer works with Claude as a thinking partner. For Mei, the article's position is that her narrower background need not rule the task out: she can take it on by working through it with Claude.